A solo founder has a booking app mockup he likes and asks how it becomes something customers can use. He made it in Claude Design, Anthropic's product for building visuals from a description, and four partners describe their own paths onward.

Replit says the Claude Design MCP integration lets builders design on-brand apps in Claude Design and "build, refine, and ship them in Replit." Lovable says people can bring their ideas to life inside Lovable "as production-ready applications." Vercel says designers and developers can take a first concept to a polished, on-brand interface, "then push it straight to Vercel to ship." Wix says Claude Design connects to Wix Headless, giving designers "a straight path to Wix's backend infrastructure." Each description is the partner's own claim.